Productive's connector for Claude has a separate Sandbox server available. Its purpose, as the Claude marketplace listing puts it, is "testing without touching live data." The ordinary connection works with the live data in a user's workspace on Productive, an agency management platform, so the Sandbox server is the alternative for test runs.